A legal operations lead has watched earlier projects stall on lines such as "sort out payroll and tax", which two teams shared and neither finished. He wants the task list for a new overseas hiring project to avoid that.

The international-expansion skill in the employment-legal plugin of Anthropic's claude-for-legal repository has a rule for this. It tells Claude to generate one open item in the expansion tracker, a YAML file of the project's tasks, for each action identified across Steps 2-4. Those steps cover hiring structure, cross-functional questions and the outside-counsel briefing. The instruction continues: "Do not collapse multiple actions into one item — each item should be completable and attributable to a single owner."

Under that rule, identifying a local payroll provider and running the permanent establishment risk analysis are separate items, one for Finance / Payroll and one for tax counsel.